Devon, a consultant, supports two clients whose developers are switching Azure DevOps and AWS CodeCommit clones to HTTPS, because Git over SSH to those services will stop working in Claude Desktop chats and tasks. He needs to find where each client lists its allowed hosts before January 4, 2027.

The location depends on the deployment:

* **Claude for Government**: in the admin portal, go to **Settings > Config > Sessions and access > Allowed network hosts**. This list can differ by organization and directory group.
* **Claude Desktop on third-party (3P)**: look in the configuration for `allowedEgressHosts`, or its earlier name `coworkEgressAllowedHosts`. In the Enterprise Admin Console, the path is **Organization settings > Desktop 3P > Capabilities > Allowed egress hosts**.

Where a list allows the Azure DevOps SSH host, Devon also allows the HTTPS host, such as `dev.azure.com`.